A travel-booking company prototyped its agent in Python and is now porting it to Go, while a sister team works in C#. Both keep typing the snake_case field names from the prototype.

In Claude Managed Agents (beta), the fields that configure Model Context Protocol (MCP) servers are spelled differently across SDK languages:

| Python and JSON | Java, PHP | C# | Go |
| --- | --- | --- | --- |
| `mcp_servers` | `mcpServers` | `McpServers` | `MCPServers` |
| `mcp_server_name` | `mcpServerName` | `McpServerName` | `MCPServerName` |
| `default_config` | `defaultConfig` | `DefaultConfig` | `DefaultConfig` |
| `permission_policy` | `permissionPolicy` | `PermissionPolicy` | `PermissionPolicy` |

The first field lists the servers an agent connects to, and the second ties a toolset to one of them. The third holds toolset defaults, while the fourth governs approval of tool calls. C# and Go agree on the last two names but differ on the acronym: C# writes `Mcp`, and Go writes `MCP`.